**Relaying claude.ai-authenticated Claude Code requests to Anthropic**

Some Claude Code sessions reach an LLM gateway while still using the developer's saved claude.ai login, because `ANTHROPIC_BASE_URL` was set without a gateway credential or company sign-in. An operator whose gateway relays these subscription requests to Anthropic has two things to pass through. One is the OAuth capability, which sits in the `anthropic-beta` header. The other is the `Authorization` header itself.